**At what point does the Java client attach `anthropic-version`?**

*Before interceptors or after? I remember it being absent when my interceptor inspected the request, but that was a while ago.*

Your memory fits v2 of the Claude API Java SDK, where the backend attached the default `anthropic-version` header only once interceptors had finished. The order is reversed in the release for API version `2026-10-21`. There the client adds the default header first, and interceptors run afterward, so they see it on the request.

The new order has one consequence for interceptors that set their own version. Since a value is already present, `putHeader("anthropic-version", version)` adds a second one. Call `replaceHeaders("anthropic-version", version)` on the request builder in that case.